A company that makes self-service kiosks for laundromats ships software updates only twice a year. Before wiring a language model into the kiosk's help screen, its lead developer needs a date to put in the release calendar: the earliest point at which the model could go away.

For Claude Haiku 5.5 (`claude-haiku-5-5`), two dates answer this. The model was released on October 7, 2026. Its retirement is set for not sooner than October 7, 2027, one year after release. The wording is a floor, not a scheduled shutdown: the model will not be retired before that day, and the actual retirement could come later. The developer can plan update cycles around October 7, 2027 as the earliest possible cutoff, and check the Model deprecations page on Claude Platform, which lists lifecycle status and retirement commitments for every Claude model.